# Review: a runbook for fixing the Slack connector over Claude Code Remote Control

A teammate drafted these steps for restoring the claude.ai Slack connector while controlling a local Claude Code session from a phone. The feature involved is Remote Control, which links the Claude mobile app or claude.ai/code to a session on your computer.

```text
1. In the Claude mobile app, send: !claude mcp login Slack
2. In the Claude mobile app, send: /mcp reconnect "Slack"
```

**Step 1 never runs.** Anything sent from the mobile app or the web with a leading `!` reaches Claude as an ordinary message; it does not execute in shell mode. `claude mcp login` therefore can't be issued from the phone. It belongs in a terminal on the computer hosting the session, and SSH is one way to get there.

**The name is wrong in both steps.** A claude.ai connector's name carries the `claude.ai` prefix, so Slack is `claude.ai Slack`.

**The quoting is reversed.** The login command takes the name in quotes, while `/mcp reconnect` takes it bare.

**A flag is missing.** Add `--no-browser` so that the command doesn't open a browser on the host computer, which might not be the device you're using.

The corrected first step, run in a shell on the host:

```bash
claude mcp login "claude.ai Slack" --no-browser
```

It outputs a claude.ai link and exits. Open that link in your browser and finish authorizing on claude.ai. The corrected second step:

```text
/mcp reconnect claude.ai Slack
```

This one does work from the phone or the web when the session runs in an interactive terminal, and it also works at the Claude Code prompt. The runbook should give the expected phone or web reply: `Reconnected "claude.ai Slack".`